**Q: A colleague told me I can post a Datadog event without an application key. True? And which fields does the event accept?**

Your colleague is right. Nearly all Datadog API endpoints need the `DD-APPLICATION-KEY` header, but `POST /api/v1/events` requires only `DD-API-KEY`, according to the datadog-api skill in Anthropic's claude-tag-plugins repository. The body has this shape:

```
{"title","text","tags":[],"alert_type":"info"|"warning"|"error"|"success","priority":"normal"|"low","aggregation_key","source_type_name","date_happened":<unix_s>}
```

The `alert_type` field is one of `info`, `warning`, `error` or `success`, and `priority` is `normal` or `low`. Give `date_happened` in Unix seconds. The remaining fields are `title`, `text`, `tags`, `aggregation_key` and `source_type_name`.